Before wiping an old lab computer or server, check whether anyone ran the standalone Claude Science app on it. The projects, chats, and saved files from that app live locally and were never stored in the user's Claude account, so the machine may have the sole copy. They survive the end of app access, yet the app won't open them afterward and nothing transfers to Claude by itself. The data to protect is the `.claude-science` folder, or whichever data location was picked instead.